**My understanding is that below-level supports in the `k12-lesson-differentiation` skill can offer sentence starters but can't hand students the scientific explanation. Have I got that right?**

Yes. Rule R3 of the skill's science reference, in anthropics/k12-teacher-skills, says below-level scaffolds must support construction of a CER (claim, evidence, reasoning) with a sentence support and must not provide the explanation itself.

R3 sets two further requirements. The scaffolds must help students access and make sense of their observations, through structured observation prompts or annotated diagrams. They must also help students move from observation to a data representation, with a guided data table or a partial model template that students populate.